# Amending MCP's governance

The Model Context Protocol (MCP) is run under a formal governance structure, and that structure includes rules for changing itself. Those rules involve two groups of people and one organization.

Lead Maintainers hold final decision authority in the project, and they alone may propose an amendment to the governance structure. The current Lead Maintainers are David Soria Parra and Den Delimarsky. Core Maintainers, who steer the overall project direction, decide whether the amendment passes. The current Core Maintainers are Peter Alexander, Caitie McCaffrey, Kurtis Van Gent, Clare Liguori, Paul Carleton and Nick Cooper. The organization is LF Projects, LLC, since MCP is established as Model Context Protocol a Series of LF Projects, LLC.

An amendment proposal has four requirements:

1. It is submitted in writing and gives a clear rationale for the change.
2. It contains the specific language that modifies the existing governance provisions.
3. It leaves a comment period of at least five days ahead of the vote.
4. It is decided by a recorded vote of the Core Maintainers.

The threshold is two-thirds of all Core Maintainers, so a simple majority does not carry an amendment. One further condition applies to an amendment that reaches the threshold: LF Projects, LLC must approve it as well.